**What overall numbers do I get after evaluating an MCP server with the mcp-builder script?**

Four summary statistics appear in the report generated by `scripts/evaluation.py`, the evaluation harness of the mcp-builder skill in Anthropic's anthropics/skills GitHub repository. Accuracy is given as correct/total, the number of questions answered correctly out of all the questions. Average task duration covers timing. Two more figures cover tool use: the average tool calls per task and the total tool calls. These statistics describe the run as a whole, and the same report also contains separate per-task results for each question in the evaluation XML file.